**`request_id`, `client_request_id`, and `attempt`**

On the `claude_code.llm_request` span in Claude Code's beta tracing, `request_id` is the API request ID of the final attempt, and `gen_ai.response.id` repeats it. `client_request_id` is the client-generated `x-client-request-id`, also from the final attempt. `attempt` gives the total number of attempts made for the request. Each retry attempt is additionally recorded as a `gen_ai.request.attempt` span event that has its own `attempt` and `client_request_id` attributes.